To find out whether a Zoom Meeting SDK for Linux bot may begin raw recording, and to begin it only if so, the code checks permission before acting. When the check does not succeed, the bot lacks what it needs: either host/co-host status or a recording token. The check is `CanStartRawRecording()`, the success value is `SDKERR_SUCCESS`, and the call that follows is `StartRawRecording()`. Both methods belong to the controller obtained from `meeting_service->GetMeetingRecordingController()`, as the Zoom plugin's `meeting-sdk/linux` skill shows.

```cpp
auto* record_ctrl = meeting_service->GetMeetingRecordingController();
if (record_ctrl->CanStartRawRecording() == SDKERR_SUCCESS) {
    record_ctrl->StartRawRecording();
}
```